**Why Anthropic's September 2025 privacy changes took effect in October**

Anthropic's Privacy Policy changes on model training, data retention and technical information were first dated September 28, 2025, but their effective date was later pushed to October 8, 2025. At the same time, Anthropic clarified wording in Section 10 of the policy on communicating with users and promoting its Services. Both adjustments, which Anthropic called minor, made up the Privacy Policy update effective October 8, 2025.